Oleg operates a Model Context Protocol (MCP) server whose simulation jobs run on a fleet of workers. He wonders whether every user answer and every stop request must reach the worker before the server replies, which would slow each call.

The MCP Tasks Extension in SEP-2663 (created 2026-04-27), which lets a server run a `tools/call` as a pollable task, does not demand that. `tasks/update` (the write method) and `tasks/cancel` are eventually consistent. This works because client behavior does not depend on the results of those two operations: the client can keep polling with `tasks/get` either way.

Task creation is the exception. It is strongly consistent, so Oleg's server must not announce a task before `tasks/get` would find it. Since SEP-2663 is a Final proposal kept as a historical record, Oleg confirms the details against the current MCP specification.